**Q: The agent announced it was going to call a tool, then my `ant` shell loop returned to the prompt with no result and no error. Where did the rest go?**

Your Claude Managed Agents session may be waiting for you. The stream-reading loop breaks at the first `session.status_idle`, and idle does not always mean finished. When the event has `stop_reason.type: requires_action`, the session needs something from the user, such as approval for a paused tool call. Attach your terminal to answer it:

```sh
ant beta:sessions connect "$SID"
```

The command loads the transcript and follows it live. If a call is waiting for approval, the input line becomes **Allow tool call?** with **Yes**, **No**, and **No, and tell the agent why**. It needs an interactive terminal unless you add `--web`. Ctrl+C detaches and leaves the session running.